**Code Review: The Python `Retriever` Class for Hybrid Search**

Under review is the class that joins vector search and BM25 keyword search in Claude Academy's "Claude with Amazon Bedrock" course.

```python
class Retriever:
    def __init__(self, *indexes):
        self._indexes = list(indexes)
    
    def add_document(self, document):
        for index in self._indexes:
            index.add_document(document)
    
    def search(self, query_text, k=1, k_rrf=60):
        # Get results from all indexes
        all_results = []
        for idx, results in enumerate(all_results):
            for rank, (doc, _) in enumerate(results):
                # Track document ranks across systems
                # Apply RRF formula
                # Return merged, sorted results
```

**Constructor.** The `*indexes` parameter accepts any number of indexes and stores them as a list. No particular index class is named anywhere in the code.

**`add_document`.** One call reaches every index through the loop. This is possible because `VectorIndex` and `BM25Index` have nearly identical APIs: each offers `add_document()` to add a text chunk and `search()` to return chunks with scores.

**`search`.** The defaults are `k=1` and `k_rrf=60`. The method gathers results from all indexes, uses `enumerate` to track each document's rank across systems, applies the Reciprocal Rank Fusion (RRF) formula, and returns merged, sorted results. Unpacking each result as `(doc, _)` discards the index's own score, since RRF works from ranks. As shown here, the body is an outline: `all_results` is still empty, and the commented steps need real code.

**Validation.** The outline checks none of its inputs. The course's notebook version does, raising an error in four cases:

- No indexes are supplied.
- The query text is not a string.
- `k` is not positive.
- `k_rrf` is negative.